Farah has a script that edits Claude Code's tool calls just before they run. Since upgrading, a custom field she used to add has vanished from the call, and one call with a malformed argument was denied outright.

Both results follow from a change in Claude Code 2.1.300. Hooks are handlers that run on Claude Code events, and PreToolUse and PermissionRequest hooks can return `updatedInput`, a replacement input for the tool call. That `updatedInput` is now validated like Claude's own input. Unknown keys are dropped, which explains Farah's missing field. Input that the tool rejects denies the call, which explains the denial.

Her fix is to have the hook return only keys the tool knows, with values the tool accepts.